Two places can help when Compliance API requests for local sessions, which run on users' machines, keep failing with 503. Service-wide incidents are posted at status.anthropic.com. A condition that returns on one run after another belongs with your Anthropic representative, unless it is the captured content error and the organization's customer-managed encryption key is currently unusable. In that case, escalate only if failures persist with a usable key. The value to include from the failed response is its `request-id` header.